**I thought the build-mcp-app skill was purely front-end, with nothing on protecting the server from abusive traffic. Correct?**

No. The `build-mcp-app` skill, part of the `mcp-server-dev` plugin in anthropics/claude-plugins-official, has a reference file devoted to the subject, `references/abuse-protection.md`. It covers four topics: Anthropic egress CIDRs (Anthropic's outbound IP address ranges), tiered rate limiting, the `trust proxy` setting, and response caching. An MCP app is still a standard MCP server underneath, with the same tools, resources and wire protocol, and the widgets are an added layer. This file deals with that server side rather than with widget HTML.